**Richpanel and the AI-Native Helpdesk**

Richpanel AI is a listing in the Claude marketplace. It provides a Claude connector through which users run their Richpanel helpdesk and AI support agent from Claude. The connector is easier to understand once it is clear what kind of product Richpanel says it is.

Richpanel describes itself as an AI-native helpdesk. A helpdesk is the software in which a support team receives and answers customer conversations. In Richpanel's account of its product, AI agents resolve customer conversations end to end, and the human team handles the exceptions. Both work in the same inbox. Richpanel says the product is built for support teams that outgrew their helpdesk.

The company frames this as a new way to run support. It contrasts two arrangements: a legacy ticketing system with AI bolted on, and a team of AI agents plus the helpdesk they work in. Richpanel presents itself as the second arrangement and as a replacement for the first. It also calls itself one of the fastest-growing choices for AI customer support, a claim that is Richpanel's own.

On scale, Richpanel's Claude marketplace listing states that more than 3,000 brands run customer support on Richpanel. The named examples are Ridge, Jones Road, Shinesty, Lashify, Lomi, Pela, Aeons and Kimberly-Clark. The listing adds that Richpanel customers together generate over $14 billion in revenue a year, a figure that describes the customers' combined revenue rather than Richpanel's own.